A Java helper in a restaurant ordering bot builds test requests for Claude from a setting that may be absent. It passes the address along wrapped in an `Optional`, or as `null`, and later guards against a missing address when reading it back.

Both habits need review in the Claude Java SDK release for API version `2026-10-21`. On the `HttpRequest` builder, the `baseUrl(Optional<String>)` overload has been removed, and `baseUrl(String)` does not take `null` anymore. The helper has to settle on a real string first:

```java
Optional<String> configured = Optional.empty();

HttpRequest request = HttpRequest.builder()
    .method(HttpMethod.GET)
    .baseUrl(configured.orElse("https://api.anthropic.com"))
    .build();
```

On the reading side, the return type of `HttpRequest.baseUrl()` remains `String`. The value can no longer be `null`, so the helper's null check on it can be deleted.